An integration developer at a travel company finds that the gateway refuses every call to one legitimate API. The failing addresses share one trait: each has a colon in the method name.

Her gateway is adapted from the Claude Tag Custom Gateway sample (anthropics/claude-tag-wif-gateway-sample on GitHub). Its path check rejects ":" because Windows/IIS-style servers strip it with the rest of an NTFS alternate data stream suffix, which can turn a path back into a traversal sequence. Some APIs use the character legitimately, for example in `resource:action` method names.

For her deployment she can remove `":"` from the rejection list in `sanitize_downstream_path` in `gateway/main.py`. In exchange she accepts the traversal risk on any upstream that strips a colon suffix. She should loosen the check only when no such server can sit behind the gateway.